The Ninout connector's listing in the Claude marketplace describes the range of forms that Claude can build through conversation. At one end is a simple contact form. At the other are complex questionnaires with conditional branching and validation. The listing's wording is: "From a simple contact form to complex questionnaires with conditional branching and validation, Claude can build it through conversation".